`api:"nullable"` is the struct tag that marks a response property as able to be `null` in the Anthropic Go SDK. The tag doesn't turn the field into a pointer: a nullable `string` simply reads as `""` when the Claude API sends `null`. Alongside the values sits the metadata struct `JSON`, tagged `json:"-"`, with one `respjson.Field` for each property.

```go
// Illustrative response struct
type Animal struct {
	Name   string `json:"name" api:"nullable"`
	Owners int    `json:"owners"`
	JSON   struct {
		Name        respjson.Field
		Owners      respjson.Field
		ExtraFields map[string]respjson.Field
	} `json:"-"`
}
```